**Syntax rules for `x-mcp-header` values**

The value of `x-mcp-header`, the Model Context Protocol (MCP) annotation that builds the `Mcp-Param-{name}` header on Streamable HTTP (revision 2026-07-28), has four textual constraints. It MUST NOT be empty. It MUST match HTTP field-name token syntax, `1*tchar`, from RFC 9110 Section 5.1. Control characters, including carriage return (CR, `\r`) and line feed (LF, `\n`), MUST NOT appear. Finally, it MUST be case-insensitively unique among all `x-mcp-header` values in the tool's `inputSchema`. A valid annotation is:

```json
"x-mcp-header": "Region"
```